**How to provision the Claude Microsoft 365 add-in against your own cloud**

This procedure is for IT admins at firms that run Claude inside Excel, PowerPoint, Word and Outlook through the Microsoft 365 add-in. The tooling is the `claude-for-msft-365-install/` directory of Anthropic's anthropics/financial-services repository. It provisions the add-in against the firm's own cloud, which can be Vertex AI, Bedrock or an internal LLM gateway, in place of Anthropic's API.

1. **Work in Claude Code.** claude-for-msft-365-install is a Claude Code plugin and not a Claude Cowork plugin.

2. **Add the repository's marketplace** if it is not already added:

```bash
claude plugin marketplace add anthropics/financial-services
```

3. **Install the plugin and start its setup command:**

```bash
claude plugin install claude-for-msft-365-install@claude-for-financial-services
/claude-for-msft-365-install:setup
```

4. **Follow the guided tasks.** The plugin walks the admin through three of them: generating the customized add-in manifest, granting Azure admin consent, and writing per-user routing config via Microsoft Graph.

**What the tool covers.** claude-for-msft-365-install stands apart from the repository's agents and vertical plugins. The repository describes it as "the on-ramp that gets the add-in deployed in a tenant." Once the add-in is in the tenant, the agents and skills of Claude for Financial Services are what runs inside it.